`max_wait_seconds` sets the upper bound for one wait on the wait tool (`wait_20261101`), which Claude calls to pause for slow results under async tools on the Messages API (Claude Opus 4.8 and newer). The property is optional and takes a whole number of seconds between `1` and `86400`.

```json
{ "type": "wait_20261101", "name": "wait", "max_wait_seconds": 600 }
```

The API informs Claude of the number and does nothing further with it. Applying the limit is your application's job.